The support team at a software vendor keeps copying records out of an internal ticketing service and pasting them into Slack so that Claude can summarize them. Hana, the team lead, wants Claude to look at the service directly, whichever teammate asks.

In Claude Tag, Anthropic's Slack app, the way to change what sessions can reach for everyone is a connection: a link to an external service that an admin sets for a channel and that holds the service's credentials. Hana doesn't configure it on her own machine; she asks an admin to add a connection for the ticketing service. The change applies to every session in the channel, so one request covers all of her teammates' threads there, and she should pick the channel with that reach in mind.